Kwame built one all-purpose helper for Claude Code that reviews code, fixes bugs, and writes SQL. It has access to every tool, and he shares it by pasting the file into team chat, where three different versions now circulate.

His helper is a custom subagent, a specialized assistant with its own context window, system prompt, and tool access. Three best practices address his problems:

* **Focus:** design each subagent to excel at one specific task, so the helper becomes a reviewer, a debugger, and a data analyst.
* **Limited tools:** grant only the permissions each one needs, for security and focus. A debugger needs Edit to fix bugs, while a reviewer can use `tools: Read, Grep, Glob, Bash`, although Bash can still change files.
* **Version control:** check project subagents into version control to share them with the team.

Kwame splits the file into three definitions and commits them to the repository.